A freelance-invoicing app uses three helpers: one talks to a time-tracking MCP server, one to a bookkeeping MCP server, and one to an email MCP server. Its developer is hunting for a place in each helper's definition to attach a login.

Credentials attach to the session instead. In Claude Managed Agents (beta) multiagent sessions, vault credentials are session-scoped: the `vault_ids` supplied when the session is created apply to every thread, a thread being the separate event stream where each agent works. In Python:

```python
session = client.beta.sessions.create(
    agent=lead_agent.id,
    environment_id=environment.id,
    vault_ids=[vault.id],
)
```

For authentication to succeed everywhere, include a vault credential for each MCP server that any agent uses, here all three, even if the lead declares none of them. Which agent can use which server is decided separately, by the servers that each agent definition declares.